**Q: How do I revoke a Claude Tag identity token? If I remove our gateway in the console, does that kill tokens already issued?**

Claude Tag identity tokens for Federated agent access can't be revoked before they expire. There is no revocation list and no introspection endpoint to query. Removing a gateway in the console does take effect on Claude's side at once: Claude stops using that gateway. A token issued before the removal, however, stays valid until it expires, which happens within 10 minutes because the `exp` claim is set 600 seconds after the token is issued. Plan for that short window when you disconnect a gateway.